Claude can reach a private MCP server at `https://<subdomain>.<tunnel-domain>/<path>` without anything listening on a public port, once a small container stack is running on the user's machine. Two containers are always present: the proxy, mcp-proxy, and the tunnel agent, cloudflared. A user with no MCP server to expose yet can add hello-mcp, a sample server built on FastMCP; otherwise it is left out. This stack is what the mcp-tunnels plugin's `/create-docker-mcp-tunnel` command sets up.